A build engineer has a newly created bridge project between a C# app and a native library, and it cannot yet find the vendor's headers or link against its library. He needs to know which Visual Studio settings to fill in and where each lives.

The Zoom plugin's UI Integration Guide for Zoom Video SDK Windows, in Anthropic's knowledge-work-plugins repository, lists the project properties for a C++/CLI wrapper:

```
Configuration Properties → General:
- Common Language Runtime Support: /clr
- .NET Target Framework: v4.8

C/C++ → General:
- Additional Include Directories: path\to\native\sdk\include

Linker → General:
- Additional Library Directories: path\to\native\sdk\lib

Linker → Input:
- Additional Dependencies: native_sdk.lib
```

The first group enables `/clr` and targets .NET Framework v4.8. The native SDK's include folder goes under C/C++, its lib folder under Linker → General, and the `.lib` file itself under Linker → Input. He substitutes his own paths and library name.